While drawing a network diagram, an infrastructure architect looks through proxy logs for connections from Claude Desktop to a search engine and finds none, although staff run searches daily. The path of web search in Claude for Government explains the gap.

A search travels in two legs. The request passes through the agency's proxy to the Claude for Government service. The service then makes the onward call to the search provider, and that call originates from inside the FedRAMP High boundary. Her diagram should therefore show the search going to the service, with the provider connection drawn from there.

Because web search routes through the service, the **Allowed network hosts** egress allowlist on the Config page does not govern it. Administrators control it by turning the **Web search** tool on or off or by requiring approval for it.